ZSky, a plugin on the Claude marketplace, lists YouTube thumbnails and covers among the things it can finish. According to its listing, it takes an image the user provides and produces a thumbnail or cover carrying a correctly spelled headline. The picture itself comes from the user, since ZSky works only with images that already exist.